**`Anthropic::BedrockClient` in the Ruby SDK**

`Anthropic::BedrockClient`, loaded by `require "anthropic"`, talks to Claude on Amazon Bedrock's `bedrock-runtime` endpoint. Created with no arguments, it uses default credentials, which resolve the region from the `AWS_REGION` environment variable. Passing `aws_region:` states the region directly:

```ruby
require "anthropic"

client = Anthropic::BedrockClient.new(aws_region: "us-west-2")

message = client.messages.create(
  model: "us.anthropic.claude-opus-4-6-v1",
  max_tokens: 256,
  messages: [{role: "user", content: "Hello, world"}]
)
```

The `us.` prefix selects the US regional endpoint. Claude Opus 4.6 doesn't support API version `2026-10-21` on Bedrock, so the SDK should be pinned rather than upgraded to the latest release, which sends it by default.